A sales enablement manager named Tomás wonders whether an automated search would reach the places where his team's real language lives. Their call recordings sit in Gong, their email templates in Google Drive, and their design files in Figma.

All three are covered by `/brand-voice:discover-brand`, a slash command in Tribe AI's Brand Voice plugin for Claude Cowork. It searches nine platforms, provided the user has connected them: Notion, Confluence, Google Drive, Box, SharePoint, Figma, Gong, Granola and Slack. Across those platforms it looks for five kinds of material: brand guidelines, style guides, messaging frameworks, templates and conversation transcripts. Transcripts matter because Tribe AI describes the plugin as grounded in how a company's best people actually communicate, and not only in what an older style guide prescribes.